**There are three IDs starting with "mem" in my Bedrock memory version list, and I keep mixing them up. Which is which?**

The prefix tells you. In responses from List Memory Versions, a beta Claude API endpoint on Amazon Bedrock, the three appear in these fields:

- `id` starts with `memver_` and identifies the memory version itself, as in `memver_011CZkZBJq5dWxk9fVLNcPht`.
- `memory_id` starts with `mem_` and identifies the memory that the version belongs to, as in `mem_011CZkZ9X2dpNyB6YbtxvB6e`.
- `memory_store_id` starts with `memstore_` and identifies the memory store, as in `memstore_01Wf3kQ8tZxB2mVr7HcJ4aNd`.

The `memstore_` value goes in the request path. The `mem_` value works in the `memory_id` query filter, which follows renames and keeps working after the memory is deleted.